**Train down, test up. And what about ties?**

*Hill-climbing a Claude app's eval with few reps. Train fell, test rose. Win? Also, two rounds tied. Which do I take?*

Don't call it a win yet. Train covers the cases read while iterating, test is the split you judge results on, and reps are repeated runs of the eval cases. At low rep counts, a drop on train paired with a rise on test should be treated as noise. Run it a second time and keep the change only if the same pattern shows up again. For your second question, when rounds tie, prefer the later one.